Before approving a new integration, Hannah, the IT lead at an architecture firm, writes down every tool it exposes and groups them by naming pattern. Reading through the Asana connector for Claude, which links Claude to Asana for coordinating tasks, projects, and goals, she notices that some tool names share a suffix and wants an exact count. The connector's page in the Claude marketplace lists three tools whose names end in `_preview`:

- `create_project_preview`
- `create_task_preview`
- `search_tasks_preview`

Two of them begin with `create_` and one begins with `search_`. No other tool named on that page carries the suffix, so Hannah's group has exactly these three entries, kept apart from listed tools such as `get_task` and `update_task`.